**Q: What is the cold-start-interview skill in the legal-clinic plugin for?**

It is the one-time setup that a supervising professor runs for a law school clinic. The skill belongs to the legal-clinic plugin in Anthropic's claude-for-legal GitHub repository, and it covers the clinic's practice areas, its jurisdiction, its supervision style and the upload of the handbook and rules. You invoke it like this:

```
/legal-clinic:cold-start-interview
```

It accepts two arguments. `--redo` runs the setup again, and `--check-integrations` re-checks which integrations are available. The result of the interview is a CLAUDE.md file that holds the clinic's context for the rest of the plugin.